**Platform list for customer-facing EFS? Same setup everywhere?**

Five platforms support offering Enterprise Frontier Safeguards (EFS) to your customers, all in beta:

- Claude API
- Amazon Bedrock (bedrock-runtime)
- Claude Platform on AWS
- Claude Models on Google Cloud (Anthropic managed)
- Claude Models on Google Cloud (Google managed)

The setup differs on two of them. Amazon Bedrock has its own guide, "Offer Enterprise Frontier Safeguards on Amazon Bedrock", which you follow both to apply and to set up EFS. On Claude Models on Google Cloud (Google managed), the Google Cloud setup steps for platforms replace the standard setup steps. If your company has a Business Associate Agreement (BAA) with Anthropic, EFS is not currently available on Amazon Bedrock or on the Google managed option.